**Q: Internal use vs. customer use on a linked cloud account: can I edit it later?**

Not always on your own. In the Enterprise Frontier Safeguards (EFS, in beta) application in Anthropic's Verification Portal, linking a cloud account can bring up a question about whether the account is for internal use or customer use. Changing your answer afterward can take a support request. Before you link an AWS account, Google Cloud project or Azure subscription, find out how it's used and check that against the definitions of internal use and customer use in the EFS setup guide. If you're applying from a vendor's link, approval through the vendor covers only your company's internal use, and the application asks you to confirm that.